Enterprise Frontier Safeguards (EFS, in beta) on Claude Platform requires customer-owned storage, a bucket in the customer's own cloud account, for Sealed Safety Data. That category is prompts, responses, and model reasoning encrypted in Anthropic's format. For Transcripts (readable copies of a prompt and response) and for Safety Cases, which the customer's team reviews, customer-owned storage is optional on Claude Platform.